**Q: An old tutorial tells me to run `/allowed-tools` in Claude Code and to change settings with `claude config`. What happened to those?**

Both changed in Claude Code version 1.0.7. The `/allowed-tools` slash command was renamed to `/permissions`. The `claude config` commands were deprecated in favor of editing `settings.json` directly.

That release made a third, related change: it migrated two settings, `allowedTools` and `ignorePatterns`, from `.claude.json` to `settings.json`. A tutorial that uses `/allowed-tools`, or that points to `.claude.json` for those two settings, describes Claude Code as it worked before 1.0.7.